`https://identity.anthropic.com/users/.well-known/openid-configuration` is the address of the discovery document for signing in with Claude (beta). An app fetches it to read configuration values such as `issuer`, `authorization_endpoint`, `token_endpoint`, `jwks_uri` and `scopes_supported`. It may not list every endpoint that an app needs. For an endpoint that is absent, the app turns to the endpoint URLs given in the Claude Platform reference "OAuth endpoints and parameters".